**A server-side second opinion in the middle of a generation**

Partway through a response, a Claude executor model can have a more intelligent model review its work so far. Anthropic performs that review server-side, as an inference pass distinct from the executor's, and quotes the executor's transcript to the reviewing model as context. Generation resumes once the guidance reaches the executor, now shaped by what it learned. This is the sequence of the Claude API's beta advisor tool, and the block that carries the guidance back is `advisor_tool_result`.